**Claude Managed Agents has an events stream and an events list. They look redundant to me. When would I pick one over the other?**

They cover different spans of time. The SSE (Server-Sent Events) stream gives you live events from the moment you connect and nothing earlier. The list is paginated and is what you use for a session's full history.

| Need | Endpoint |
| --- | --- |
| Live events from connection onward | `GET /v1/sessions/{id}/events/stream` |
| Full history | `GET /v1/sessions/{id}/events` |

A screen that follows a turn as it happens reads the stream, while a job that exports a transcript pages through the list. To show past and live events together, open the stream, fetch the list, and dedupe by event ID. The live-preview events `event_start` and `event_delta` appear only on the stream.